Claude Platform on AWS supports Enterprise Frontier Safeguards (EFS), Anthropic's beta Zero Data Retention offering for eligible organizations. Customer-managed encryption keys are available there with AWS KMS. Access Transparency, the feature that records access to your data by Anthropic personnel, turns on for one workspace at a time on this platform.